**Glossary: four terms used when building an eval for a Claude application**

An eval for a Claude-powered application has three parts: a set of input examples, a runner that executes the app on each input, and a way to grade each output. Four terms come up repeatedly.

**Entry point.** The function or command through which the application really calls Claude. The runner has to go through it. An eval script that rebuilds the Claude call from scratch holds a second copy of the logic. That copy silently diverges from what production does, and the scores then measure the wrong thing.

**Model judge.** An LLM that grades the app's outputs, usually against a rubric, which is a written description of what a good output looks like. Such judges are convenient, and their grades are usually reasonable. They can also be gamed, and they can fixate on surface features. Where code can test the property directly, that programmatic check is preferred.

**Pilot.** A small measured run of the eval. Its `usage` values are the basis for projecting the cost of the full run: run the pilot, read `usage`, then multiply up. A survey of historical logs is not a substitute.

**Sign-off.** An explicit approval from the person who will rely on the eval. Two are always needed, one for the inputs and one for the grading method. They are the actual product of the work. Forty inputs that look plausible and a rubric that looks sensible, generated without being shown to that person, make an eval that nobody trusts.